In Anthropic's small-business plugin, the seo-ai-visibility skill's catalog refresh (its bulk pass over a store's product listings) carries a warning about `Product` schema, the structured data for store products. The guidance says that most store platforms generate this markup themselves. Claude is therefore told to check what is already there before adding anything, so that it does not create a second, conflicting block.